Relevant Policies is a section of the memo template in the internal-investigation skill, part of the employment-legal plugin in Anthropic's claude-for-legal GitHub repository. It covers only policies that were in effect at the time of the alleged conduct and that bear on the issues under investigation. The version of each policy is cited. Policies adopted after the conduct are not to be cited.